The Claude Cookbook tutorial on Programmatic Tool Calling (PTC), dated November 24, 2025, configures the Anthropic Python SDK client in three steps. First, a `.env` file holds the API key:

```
ANTHROPIC_API_KEY=your_key_here
```

Next, `load_dotenv()` from the `dotenv` package loads the environment variables, and finally the client is created with no arguments:

```python
from dotenv import load_dotenv
import anthropic

load_dotenv()
client = anthropic.Anthropic()
```